**Briefing: Claude in Chrome reaches general availability (August 26, 2026)**

**What was announced.** On August 26, 2026, Anthropic made Claude in Chrome generally available on every paid Claude plan. The same announcement changed how much Claude can do without supervision. Claude could now act autonomously in the browser and no longer needed the user's approval for every step. Before each action is performed, a safety classifier validates it to confirm that it is safe and that it matches what the user asked for.

**What the product is for.** Many everyday tools connect to Claude, but many others do not. Anthropic's examples of the second group are internal dashboards, legacy systems and vendor portals, and Claude in Chrome is how Claude reaches them. Working with the user's existing logins, it can view the page that the user is on, read and type text, click links, navigate between pages and fill out forms.

**How a session runs.** A user gives Claude a task in the browser, and the work can span several tabs. The conversation can then be continued in the Claude desktop, mobile and web apps.

**Why there was a pilot first.** Anthropic first announced Claude in Chrome as a pilot in the previous year. The pilot let the company test the product while shoring up its defenses against prompt injection, which means malicious instructions hidden in websites, emails or documents that try to trick an AI agent into acting against the user's wishes. Anthropic said that these defenses gave it the confidence to make Claude in Chrome generally available.